**Q: What does it look like when an Agent Skill ships a script as a tool? Is there a real example?**

Anthropic's article "Building agents with Agent Skills" (January 22, 2026) shows one for styling slides. The script expects exactly one `<pptx>` argument, prints a usage line and exits otherwise, and then loops over the slides:

```python
# anthropic/brand_styling/apply_template.py
import sys
from pptx import Presentation

if len(sys.argv) != 2:
    print("USAGE: apply_template.py <pptx>")
    sys.exit(1)

prs = Presentation(sys.argv[1])
for slide in prs.slides:
    ...
```

The skill's documentation file, `slide-decks.md`, lists the brand colors for each slide type and simply references the script:

```markdown
## Anthropic Slide Decks
- Intro/outro slides
  - background color: `#141413`
  - foreground color: oat
- Section slides:
  - background color: `#da7857`
  - foreground color: `#141413`

Use the `./apply_template.py` script to update a pptx file in-place.
```